New to a water treatment facility, a junior process engineer has inherited years of recorded data and no guide to it. She cannot tell which signals are stored, what each one measures, or whether a given reading is in liters or gallons.

The find-tags skill in the Timebase Historian plugin for Claude is made for this sort of orientation. In the Timebase Historian, a dataset contains tags, and a tag measures something and carries time-series values. The skill finds datasets and tags and says what they hold.

Specifically, find-tags reports which datasets exist, which tags are in a given dataset, what a tag measures, its units and its latest value. The engineer can begin by asking which datasets exist, move on to the tags inside one of them, and then check the units and latest value of the tag she cares about.